**The non-lawyer gate before signature**

The `vendor-agreement-review` skill in Anthropic's claude-for-legal repository places a check before Claude generates a signature envelope or routes an agreement for countersignature. Claude reads `## Who's using this` in `~/.claude/plugins/config/claude-for-legal/commercial-legal/CLAUDE.md`. If the Role is Non-lawyer, it says: "This step has legal consequences (signing binds the company to the whole agreement). Have you reviewed this with an attorney?" The skill forbids going past this gate without an explicit yes.